**Case study: one shared agent, one unusual session (Claude Managed Agents, PHP)**

A team runs a coding assistant on Claude Managed Agents from a PHP application. Its agent, the reusable and versioned configuration object, was created with `model: 'claude-opus-5-6'`, a `system` prompt and a list of `tools`. Those three settings live on the agent, so the code that starts sessions (individual runs) never repeats them.

For everyday traffic the session simply points at the agent. PHP gives two ways to do that in `$client->beta->sessions->create`:

```php
// ID only
agent: $agent->id

// ID and version, as a typed object
agent: BetaManagedAgentsAgentParams::with(id: $agent->id, version: $agent->version)
```

The team picks the typed object because it wants the code to state which version of the agent a session uses. Its `::with()` call has no `type:` argument, which matches PHP SDK 1.0.0 and newer. On releases before 1.0.0, most `::with()` calls demand `type:`, so the team checks its installed version before copying the line.

One afternoon a developer wants to try a stricter system prompt on a single task. She considers creating a second agent just for the trial, but the platform has a narrower tool. The `agent` argument has an `agent_with_overrides` form that replaces `model`, `system` or `tools` for the session being created. The override ends with that session's scope: other sessions that reference the same agent continue with the values the agent defines. If the stricter prompt proves better for everyone, the change is then made to the agent itself.